**Following a service account's workspace access**

To learn when a service account joined a workspace, left it, or received a different role there, query Claude's compliance activity feed with `GET /v1/compliance/activities`. Joining is logged as `platform_service_account_workspace_member_added`, leaving as `platform_service_account_workspace_member_removed`, and a role change as `platform_service_account_workspace_member_updated`. The account's own lifecycle has separate names: creation is `platform_service_account_created`, edits are `platform_service_account_updated`, and archiving is `platform_service_account_archived`.